**When a Claude Tag Bundle covers too many repositories**

Naming repositories one by one eventually hits a ceiling in the Claude Tag API (beta, Claude Enterprise organizations only). A list that gains an entry can't go past 1000, and a Bundle is also limited in how many GitHub accounts it spans and how many repositories it reaches in a single account. Writing `owner/*` in the write list, `repositories`, grants a whole GitHub organization with one entry. Any request over a limit has to be resent within it; until then the response is `400` with `repository_limit_exceeded`.